**I assumed every call to Claude Models on Google Cloud (Anthropic managed) needs a workspace ID in the URL. Is that true even for organization-wide endpoints?**

No. Three groups of routes need no workspace ID: the organization-level routes under `/v1/organizations/`, the user profile routes under `/v1/user_profiles`, and the routes under `/v1/compliance/`. They are served from a second base URL that leaves the workspace out:

```text
https://claude.googleapis.com/v1/projects/{project}/locations/global/claudeOrganization/invoke
```

Here `claudeOrganization` stands where the workspace-scoped URL has `workspaces/{workspace}`. Over raw HTTP, you select the correct base and append the route's path. With the SDK client (in beta; `AnthropicGoogleCloud` in Python), the latest version picks between the organization URL and the workspace URL per request, provided that you have not set the base URL yourself.